**Code review: is `max_retries=10` overkill?**

*A teammate's pull request for our Claude async tool loop sets ten retries on the Python client. I thought leaving the SDK defaults alone was the norm. Should I ask them to remove it?*

Keep it. Your teammate is matching Anthropic's async tool loop example, which builds its client this way:

```python
import anthropic

client = anthropic.Anthropic(max_retries=10)
```

By default the SDK retries a failed request 2 times, and this setting raises the limit to 10. An async tool loop calls the Messages API while slow tools are still working in the background. With only the default retries, a short API overload could end the loop while one of those calls is running. The higher limit is there to get through that brief overload.